Mirroring Claude's state purely from events was the plan at a property-management firm: add a row on each creation, remove it on each deletion, update settings on each change. After some months the mirror no longer matches reality.

The Compliance API Activity Feed stays silent in three cases, and each one leaves such a mirror stale:

- The organization's retention policy deletes a chat, project or published artifact. No `claude_chat_deleted`, `claude_project_deleted` or `claude_published_artifact_deleted` activity is recorded.
- A user deletes a scheduled task, and sessions are deleted as a result. Those sessions get no `ccr_session_deleted` activity.
- Anthropic changes a setting's default. The feed records no activity.

Rows without a `*_deleted` event should be marked "no deletion recorded", because the content may be gone anyway. For settings, the Get effective organization settings endpoint returns the current value.